When an earnings update says whether a company beat or missed expectations, the consensus estimates it relies on have to be the ones from before the earnings release, not those from after it. The checklist wording is "Consensus estimates are pre-earnings (not post-earnings)". That line appears among the publication-timing items in `best-practices.md`, the best-practices reference of the earnings-analysis skill in the earnings-reviewer plugin of anthropics/financial-services, an Anthropic GitHub repository.